# Decision guide: do members also sign in from inside your network?

Claude Enterprise offers two ways to send Claude's OAuth calls through an MCP tunnel to an authorization server. Split metadata edits two published documents, the authorization server's metadata and the MCP server's `/.well-known/oauth-protected-resource`. **Tunnel OAuth configuration** stores the URLs in a connector setting and leaves both documents alone. Start by listing who else reads those documents.

**If clients on your own network read them, avoid split metadata.** After the edits, every reader receives tunnel hostnames, which accept connections only from Claude. A local client, such as Claude Code on a member's computer, can then no longer sign in. Set **Tunnel OAuth configuration** in this case.

**If no such clients exist, weigh the issuer change.** Split metadata replaces `issuer` with the tunnel hostname of the authorization server's route. Check each other application that validates `issuer`. Where the authorization server writes `issuer` into its tokens, the MCP server has to accept the old value as well as the new one.

**Know what the connector setting costs.** It needs a new connector. An Owner first removes any connector that the MCP server already has, and each member then connects again. The Owner adds a custom connector in claude.ai at **Organization settings > Connectors**, selecting **Web** if asked for a type. With OAuth as the **Sign-in method**, the setting is under **OAuth client**, inside **Advanced** when the dialog has that panel.

The values entered there can't be edited afterward. A correction means removing and adding the connector once more, which makes members reconnect a second time, so check the values before they go to the Owner.